In the Claude Platform Skills API, `POST /v1/skills/{id}/versions` publishes a new version of a skill that already exists. The `{id}` segment holds that skill's ID, so the new version lands under the skill it belongs to. For a custom skill with the ID `skill_abc123`, the request line reads:

```http
POST /v1/skills/skill_abc123/versions
```

This operation is called Create Version. It should not be confused with Create Skill, `POST /v1/skills`, which has no ID in its path and is the call for creating a new skill.